A newly published Claude skill can stay unlisted for colleagues for a short while, typically a few minutes. The cause is security scanning: when a Team or Enterprise organization has it turned on, a skill must pass the scan before others see it listed. Apart from that check, an organization that requires no review makes a skill installable by all of its members from the library once the author clicks "Publish to org."